# The content limit and the 1 MB request cap

The content limit for Claude OpenTelemetry spans defaults to 0.75 MB per span in Full content mode, the mode that records prompts and responses from the Claude API and Anthropic SDK. That figure sits beneath 1 MB, the request limit that many observability platforms and proxies enforce. Not every setup follows that pattern. Where your platform rejects large requests, or a proxy standing in front of it does, set the limit lower.